The other side in Devon's deal keeps adding files to the shared document repository without notice. As a junior lawyer on the acquiring company's legal team, he worries that an important contract will land there on a week when nobody checks.

The dataroom-watcher agent in Anthropic's Corporate Counsel Plugin (corporate-legal, in the claude-for-legal repository) covers this case. It belongs to the plugin's M&A module and, being an agent, runs on a schedule instead of waiting for someone to type a command. Its default cadence is weekly.

It does three things. It watches the virtual data room (VDR), where the deal documents are kept, for new uploads. It flags the uploads that match high-priority categories. It also runs closing checklist status, so Devon's check on new documents comes together with a check on where closing stands.